**Where server communication belongs, and where data use belongs**

A developer building on the Model Context Protocol (MCP) has to decide which code talks to the MCP server and which code decides what to do with the resource data that comes back. The clean arrangement puts all server communication in the MCP client, in functions such as `read_resource`, which fetches a resource by URI. Application logic calls the client and concentrates on using the data well. This split between client and application is the separation of concerns for MCP applications.